In Anthropic's Python SDK, `client.organization.retrieve()` takes no arguments and fetches the organization tied to the credential in use. It calls `/v1/organizations/me`, the organization info endpoint of the Claude Admin API.

```python
client = anthropic.Anthropic()

organization = client.organization.retrieve()

print(f"id: {organization.id}")
print(f"name: {organization.name}")
```

The response holds three fields: `id` (for example `"12345678-1234-5678-1234-567812345678"`), `type`, whose value is `"organization"`, and `name`.